**Wrong answers that start with how documents were split**

Completely wrong answers from a RAG (Retrieval Augmented Generation) application on the Claude API can come from irrelevant context that was placed in the prompt. One cause of that irrelevant context lies earlier in the pipeline, where source documents are broken into pieces. That step is called text chunking. The quality of the whole system depends directly on it, so it ranks among the most critical parts of building the pipeline.